In anthropics/claude-code-playground, the Anthropic DevRel team's unofficial GitHub playground of Claude Code setups, skills and demos, the `skills/` directory is organized as one folder per skill. Each folder contains two things. The first is the skill itself, meaning a `SKILL.md` file plus any supporting files. The second is a README, which is based on the template at `_template/README.md`.